**Decision guide: optional inputs of the Claude Code Security Reviewer**

The GitHub Action anthropics/claude-code-security-review uses Claude Code to look for vulnerabilities in pull requests (PRs). Each need below matches one of its optional inputs.

*You want a different model.* Set `claude-model` to a Claude model name. Left alone, it uses Opus 5.6, identified as `claude-opus-5-6`.

*You want a different time limit.* The input `claudecode-timeout` is the timeout for the Claude Code analysis, measured in minutes, and its default is `20`.

*You do not want comments or artifacts.* Both `comment-pr`, which decides whether findings are commented on PRs, and `upload-results`, which decides whether results are uploaded as artifacts, start at `true`. Set either one to `false` to switch it off.

*Some directories should not be scanned.* Pass them to `exclude-directories` as a comma-separated list. This input has no default.

*You want analysis on each commit.* Setting `run-every-commit` to `true` runs Claude Code on every commit and skips the cache check. The default is `false`, and the README warns that enabling it may increase false positives on PRs with many commits.

*You want your own rules for filtering.* Point `false-positive-filtering-instructions` at a text file of custom false positive filtering instructions. It takes a path and has no default.

*You want to add to what the audit is told.* Give `custom-security-scan-instructions` the path of a text file containing custom security scan instructions, which are appended to the audit prompt. It has no default either.

None of these inputs has to be set.